**The pricing page opened, but the figure isn't visible yet**

Imagine that `claude-opus-5-6` was asked for a price, and your application has returned a screenshot and the tab's URL. If those don't show the figure, the model can send another round of calls, such as `get_page_text`, for your code to run. Once the returned page text, accessibility tree, screenshot or tab state is sufficient, it writes the answer in text. This choice between more member calls and a final reply is the last step of the browser use tool's agent loop on the Claude API.